A generic `401` authentication error arriving after the whole retry budget was used up is how Claude Code versions before v2.1.208 reported a broken key helper: they kept resending the request with the placeholder credential used when no key is returned. Since v2.1.208, the problem shows within three attempts. Claude Code runs the script configured in `apiKeyHelper` again and retries the request at most two more times, then displays `Your apiKeyHelper script is failing`.